Choosing a different Claude model will not change the release status of tool execution on your own infrastructure in Claude Managed Agents: it is beta whichever model the agent uses. Developers on the Claude API and developers on Claude Platform on AWS get the same coverage, all models in beta, through the Managed Agents API. The feature with this status is self-hosted sandboxes, and using it requires the `managed-agents-2026-04-01` beta header.